Who posts the `@claude steward` comment matters on a colleague's GitHub pull request. Say you want Claude Code's PR Steward working on a pull request your teammate opened, and it hasn't started. If that teammate has their own PR Steward option set to **Off**, ask them to leave the comment, since the cause is their option and not yours.